Setting an update policy through MDM can make Claude Desktop stop reading a locally configured proxy. In version 18.19841.0 or later, six keys come only from the managed profile once it contains certain update keys. The six are `egressProxyUrl`, `egressProxyPacUrl`, `relaunchEnforcementHours`, `updateViaUpdatesHost`, `releaseChannel` and `disableAutoUpdates`. The trigger is a profile that sets at least one of `autoUpdaterIdleRestartHours`, `autoUpdaterEnforcementHours`, `releaseChannel` or `disableAutoUpdates`.